**Review notes: a draft rollout plan for Claude's unified HIPAA configuration**

These comments cover four lines from an admin's draft plan for a Claude Enterprise organization moving to the unified HIPAA configuration, under which the Business Associate Agreement (BAA) with Anthropic can cover Claude Code cloud sessions and other cloud features.

> "Re-enable network access and GitHub right away so cloud sessions work as developers expect."

Add a step first: review the organization's own network policy. Network access and GitHub can both give cloud sessions an outbound path, and the BAA doesn't cover data that leaves that way.

> "Verify the rollout by having a developer run `/status`."

Keep this check, but narrow the claim. Claude Code (local mode) has to be restarted first, and `/status` should then list HIPAA on the Organization configuration line. A pass confirms local coverage only. It says nothing about whether the unified HIPAA configuration is applied.

> "Departing staff laptops need no action because session data is cleaned up automatically."

Change this line. Cleanup of local Claude Code and Cowork session data runs only when a member opens the app. Wipe the computer when a member leaves, and keep full-disk encryption on.

> "Pull local sessions from the Compliance API once a quarter."

A quarter is too long. The Compliance API reads local Claude Code and Cowork sessions for up to 30 days, or for the retention period if that is shorter. It also reads chat activity and cloud sessions. Note in the plan that it must be on for the organization, and that Claude Code sessions aren't captured while zero data retention (ZDR) for Claude Code is in place.